A `search_result` block, the Claude API's container for citable developer content, may carry a `cache_control` field. Its value is an object that holds cache control settings, such as `{"type": "ephemeral"}`. The field is optional and sits at the top level of the block, beside the required `type`, `source`, `title` and `content`:

```json
{
  "type": "search_result",
  "source": "kb://article-1234",
  "title": "Article Title",
  "content": [{"type": "text", "text": "..."}],
  "cache_control": {"type": "ephemeral"}
}
```